**How to set up an earnings calendar with the catalyst-calendar skill**

These steps follow the `catalyst-calendar` skill from the equity-research plugin in Anthropic's anthropics/financial-services repository on GitHub. A catalyst is an upcoming event that could move a stock.

1. **Fix the scope.** List the companies to track, by ticker or by name, and state the sector or industry focus. Decide whether macro events such as Fed meetings, economic data and regulatory deadlines belong on the calendar. Pick a time horizon of the next 2 weeks, month or quarter.

2. **Collect earnings and financial events.** This is one of four categories in the skill, alongside corporate, industry and macro events. For each company, find the quarterly earnings date and time, noting whether it falls pre-market or post-market. Add the annual shareholder meeting, any investor or analyst day, any capital markets day, and debt maturity or refinancing dates.

3. **Enter each event as a row** in the calendar table:

| Date | Event | Company/Sector | Type | Impact (H/M/L) | Our Positioning | Notes |
|---|---|---|---|---|---|---|
| | | | Earnings/Corp/Industry/Macro | | Long/Short/Neutral | |

4. **Recheck the dates.** The skill warns that earnings dates shift. Verify them closer to the date against company investor relations (IR) pages and Bloomberg/FactSet.

5. **Watch for pre-announcements.** Track the companies that have a history of pre-announcing, whether the news was positive or negative. The skill calls this pre-announce risk.